`references/widget-templates.md` belongs to the `build-mcp-app` skill of the `mcp-server-dev` plugin, published in anthropics/claude-plugins-official. The file provides reusable HTML scaffolds for four kinds of widget: picker, confirm, progress and display. A widget in this sense is an interactive UI component that an MCP app, an MCP server that also serves UI resources, renders inline in the chat surface.